Working with the structure of Zoom Rooms locations and working with a location's settings require separate granular OAuth scopes, each with a read form and an update form. The endpoints say "structure", but the matching scope says "hierarchy". The Zoom plugin's `granular-scopes.md` reference lists the following, all completed by `:admin` or `:master`:

```
Get Zoom Room location structure      zoom_rooms:read:location_hierarchy
Update Zoom Rooms location structure  zoom_rooms:update:location_hierarchy
Get location settings                 zoom_rooms:read:location_settings
Update location settings              zoom_rooms:update:location_settings
```